The Claude for Excel and Claude for PowerPoint add-ins support every skill that is already set up in Claude through the desktop or web app. A skill is a saved, repeatable workflow, and both personal and organization-wide ones work inside the add-ins out of the box. Anthropic notes that this matches how MCP (Model Context Protocol) connectors behave in the add-ins.